**Walk me through a concrete case. What would an agent actually do with an escalated support ticket?**

Anthropic uses this very scenario as an illustration in its guide "Building Effective AI Agents." An agent handling customer support escalations could read the issue, check the account history, consult knowledge bases, draft personalized responses and loop in specialists. According to the guide, it could do all of this without human intervention. The example describes what an agent could do and is not a report on a named deployment. Anthropic offers it to show how agents differ from traditional automation, which needs every step scripted in advance.